A flight-delay agent looks up departures through tools. Its database layer stores only the readable text of Claude's replies, and after the first lookup the code removes tools that seem unneeded. Partway through some conversations, requests start failing with a 400 error.

Both habits conflict with what the Claude Messages API expects. During tool use, the `thinking` and `tool_use` blocks in a response's `content` array must be sent back exactly as they came, inside an `assistant` message. In addition, once a request has been sent, its `system`, `tools` and messages should stay unchanged for the rest of the conversation. Otherwise, sending `thinking` blocks back to a model with preserved thinking can return a 400 error.

The developer stores each response's whole `content` array, keeps the tool list and system prompt fixed, and only appends new messages after the existing ones.